No token arrives. A developer of a crossword app has added a step to a GitHub Actions job that should obtain GitHub's signed proof of the run's identity, ahead of a call to the Claude API for clue suggestions. The step itself looks right, but nothing in the workflow file grants the job permission to ask.

GitHub issues an identity token only to jobs that explicitly request it. Workload Identity Federation (WIF), which exchanges that token for a short-lived Anthropic access token, therefore depends on the `id-token: write` permission being present in the workflow:

```yaml
permissions:
  id-token: write
  contents: read
```

The permission may be added at either of two levels: the workflow level or the job level. The crossword developer can put the block at the top of the workflow file, or inside the job that calls Claude. Either way, `id-token: write` is the line that allows the token request.